A garden-center chatbot sends its 50,000-token plant catalog to Claude Sonnet 5.5 with every shopper question, and the owner wants to see in dollars what reusing that text would change.

Prompt caching fits: the catalog is written to a cache, and later requests read it at a lower price. Claude Sonnet 5.5's list prices per million tokens are $2 USD for input, $2.50 for a 5-minute cache write, $4 for a 1-hour cache write, $0.10 for a cache read, and $10 for output.

For the 50,000-token catalog, that works out to $0.10 each time it is sent as ordinary input, $0.125 for a 5-minute write, $0.20 for a 1-hour write, and $0.005 for each read. A 500-token answer adds $0.005. These rates belong to Claude Sonnet 5.5; cache-read prices differ by model, so another model needs its own figures.